**How large a single graphic in a mod can be**

When sizing graphics for a Claude Code mod, four numbers set the upper bounds per element. A grid of 255 by 255 columns and rows is the most for an `Image`, while 512 columns by 256 rows is the most for a `Raster`. SVG markup of up to 131,072 characters fits in the `source` of an `Svg`. Eight numbers is the allowance for the `values` of a `Shader`.